Thinking titles (beta status lines sent while Claude thinks) are requested in the Claude Python SDK through `client.beta.messages.stream`. Titles come as `"thinking"` events and the answer as `"text"` events. This example uses Claude Opus 5.6 with adaptive thinking.

```python
client = anthropic.Anthropic()

with client.beta.messages.stream(
    model="claude-opus-5-6",
    max_tokens=16000,
    betas=["thinking-display-titles-2026-12-01"],
    thinking={"type": "adaptive", "display": "titles"},
    messages=[
        {
            "role": "user",
            "content": "In five steps, plan a no-downtime move of a 2 TB orders table.",
        }
    ],
) as stream:
    for event in stream:
        match event.type:
            case "thinking":
                print(event.thinking, end="", flush=True)
            case "text":
                print(event.text, end="", flush=True)
```